A warehouse inventory assistant has to run Claude Opus 4.5 through the company's Amazon Bedrock account, and its developer is about to paste in the model string that a colleague uses on the Claude API, `claude-opus-4-5-20251101`. Amazon Bedrock names the model differently. Claude Opus 4.5 is served there on the `bedrock-runtime` endpoint, which covers the InvokeModel and Converse APIs, and it takes a Bedrock-style model ID:

```
global.anthropic.claude-opus-4-5-20251101-v1:0
```

The developer should copy the whole string, including the `global.anthropic.` prefix and the `-v1:0` suffix, into the InvokeModel or Converse call. Claude Platform on AWS is a separate platform, where the ID is `claude-opus-4-5`. Claude Opus 4.5 is deprecated, so the current Opus model, Claude Opus 5.6, is the recommended replacement.